One certificate authority (CA) across three clusters is a design that a setup token can't deliver for Claude Enterprise MCP tunnels, because a setup token doesn't allow several clusters to share a CA. The shared CA has to be one that you create and that an Owner (either Owner or Primary Owner) adds in claude.ai. Wanting such a shared CA is one of the reasons to choose your own certificates.